Span deliveries from the Claude API can begin to fail after a credential rotation if the rotation job authenticated with an API key that was refused. In that case the OpenTelemetry destination, which stores the endpoint and the headers used to reach your observability platform, still holds the previous credentials. The failure appears once the platform revokes them. To prevent it, have the job that rewrites the destination's headers authenticate as a service account with the admin role, using an `org:admin` token in place of an API key.